**I just installed the MakeBox for Etsy plugin in Codex and I'm a bit lost. I figured installing it was the whole setup, or is there a login step I've skipped?**

Installing it is not quite the whole setup. Once the MakeBox for Etsy plugin is installed, you sign in to MakeBox, and you only need to do that one time. In Codex, open Settings, go to Plugins, then MCPs, choose makebox, and select Authenticate. That sign-in is to MakeBox. Your Etsy shop gets connected in MakeBox, and the plugin is never the place where that connection is made.